**The Claude Code GitHub Action: two patterns compared**

The action `anthropics/claude-code-action@v1` serves custom CI jobs that go beyond review. It runs the Claude Code agent on pull request comments, scheduled jobs or any GitHub event, and its progress is visible step by step in the Actions tab.

*The mention pattern* implements changes from a comment. Its file, `.github/workflows/claude.yaml`, triggers on `issue_comment` and `pull_request_review_comment` with `types: [created]`, guarded by `if: contains(github.event.comment.body, '@claude')`. Since Claude pushes commits and posts comments about its work, the job grants `contents: write`, `pull-requests: write` and `issues: write`, along with `id-token: write` and `actions: read`. It runs `actions/checkout@v6` with `fetch-depth: 1`, then the action with `claude_args: "--max-turns 5 --model claude-sonnet-5"`.

*The schedule pattern* produces reports. A `schedule` trigger such as `cron: "0 9 * * *"` fires at 9:00 UTC, and an optional `workflow_dispatch` allows manual starts. The job holds `contents: read`, `issues: read` and `id-token: write`, sets a `prompt`, and restricts tools with `--allowedTools "mcp__github__list_commits,mcp__github__list_issues"`. No comment is posted automatically, so the result is read in the run's log.

Both patterns are tuned through `claude_args`, whose CLI arguments pass directly to Claude Code. The `--max-turns 5` argument hard-caps the agent loop. Unattended jobs need a permission mode that doesn't pause to ask, as no one can reply. Allowed tools should match the job exactly, meaning read-only for a report.

Both also pass `anthropic_api_key: ${{ secrets.ANTHROPIC_API_KEY }}`, which Claude API runs require unless they use `claude_code_oauth_token` (from a Claude subscription) or workload identity federation (through a Claude Console service account, with no stored secret). Runs routed by `use_bedrock` (Amazon Bedrock), `use_vertex` (Google Cloud's Agent Platform) or `use_foundry` (Microsoft Foundry) sign in with the cloud account instead of that key.